**Code review: a Python cost estimator for Claude Platform on AWS**

Claude Platform on AWS invoices usage in Claude Consumption Units (CCUs) rather than per million tokens. The CCU serves only for marketplace invoicing, and 100 CCU equal $1.00 USD of fees owed after discounts. The Python function under review estimates the CCUs for a Claude 4.6 or later model from a USD amount already rated at standard prices.

```python
def estimate(standard_usd, discount):
    ccus = standard_usd * 1.1 / 0.01
    ccu_price = 0.01 * (1 - discount)
    return ccus, ccu_price
```

**Comment 1: the discount is in the wrong place.** The code lowers the unit price. The CCU price never moves from $0.01 USD. A negotiated discount is applied when token usage is converted to CCUs, so it shows up as a smaller metered quantity. The CCU count returned here would be higher than the count on the AWS bill. Claude in Microsoft Foundry treats discounts the same way.

**Comment 2: the 1.1x factor is unconditional.** For Claude 4.6 and later models, the multiplier applies when a request uses `inference_geo: "us"`. The default is `inference_geo: "global"`, which is charged at standard pricing.

Suggested revision:

```python
CCU_PRICE_USD = 0.01

def estimate_ccus(standard_usd, discount, inference_geo="global"):
    multiplier = 1.1 if inference_geo == "us" else 1.0
    owed_usd = standard_usd * multiplier * (1 - discount)
    return owed_usd / CCU_PRICE_USD
```

As a check, $200 of standard-rate usage with a hypothetical 10 percent discount gives $180, or 18,000 CCU, with `"global"`. The same usage with `"us"` gives $198, or 19,800 CCU.